Free-trial users of a website-audit tool get up to $5 of agent work. A background loop checks usage every few seconds and sends an interrupt once the total passes the limit, but model requests keep starting between checks.

Claude Managed Agents handles this with a session budget, and it should replace the loop. The platform's gate runs before each model request: it checks whether consumed list cost has reached the cap and pauses the thread if so. The budget's amount is in cents, so "500" is $5.

At the cap the session goes idle with `stop_reason: budget_reached` instead of terminating. It accepts only settle events (`user.tool_confirmation`, `user.tool_result`, `user.custom_tool_result`, `user.interrupt`), and a `user.message` gets a 400. No event resumes it. When a trial user upgrades, the tool updates the budget to a value above the consumed list cost, or removes it with `"budget": null`, and the paused work resumes automatically.